Claude API version `2023-06-01` removed two legacy values from responses, `exception` and `truncated`. It was the second version of the API, following the initial `2023-01-01` release, and the removal shipped alongside a new format for streaming server-sent events. A client that sends `anthropic-version: 2023-06-01` should not expect either legacy value in what the API returns.